Eight sections make up the body of the process document: Purpose, Scope, RACI Matrix (a table of who is Responsible, Accountable, Consulted and Informed), Process Flow, Detailed Steps, Exceptions and Edge Cases, Metrics, and Related Documents. Above them sits a header naming the Owner, the Last Updated date and the Review Cadence, which is quarterly or annually. This layout is the Markdown output template of `/process-doc`, a skill in the Operations plugin of Anthropic's anthropics/knowledge-work-plugins repository.